**Questions and answers about the Zoom plugin's plan-zoom-integration skill**

plan-zoom-integration is a planning skill in the partner-built Zoom plugin for Claude, kept in Anthropic's knowledge-work-plugins GitHub repository.

*What usage does the skill document?*
Its `SKILL.md` shows the line below, with the argument hint "<what you want to build>".

```text
/plan-zoom-integration $ARGUMENTS
```

The frontmatter of the same file, however, contains the setting `user-invocable: false`.

*Which risks should a plan raise?*
Claude is told to call out hard risks early, and the skill names five candidates: OAuth setup, webhook verification, SDK environment limits, marketplace review, or MCP client constraints.

*How should a plan end?*
The last workflow step has Claude close with the smallest deliverable that proves the architecture.

*Which other skills does it point to?*
Four are listed as related, and the plugin's README describes each one. The start skill begins from a Zoom app idea and routes the user to the right product and build path. With setup-zoom-oauth, the user chooses the auth model, scopes, and redirect flow for a Zoom app. For an embedded or managed Zoom meeting flow there is build-zoom-meeting-app. Bots, recorders, and real-time meeting processors are the subject of build-zoom-bot.

*Where are placeholders and connected tools explained?*
The skill refers to CONNECTORS.md for two cases: when a placeholder looks unfamiliar, and when someone needs to check which tools are connected.